**Is it fine for my frontend to send the Claude user profile ID, with the backend forwarding it?**

*It would save us a database lookup, and the IDs are opaque anyway.*

Don't forward it. The `uprof_` ID decides which end customer a Claude API request is attributed to. If you accept it from the client, one end customer could submit another's ID and send requests under that user profile. Look the ID up in your own record of whoever is signed in, and never use a value that their client supplies. Apply it in a single shared place, such as your gateway or your API client wrapper.